Sophie has yearly cash flow forecasts, a value for the years beyond them and a discount rate. Her editor wants a price per share.

The last two Discounted Cash Flow steps in the initiating-coverage skill's valuation reference, from Anthropic's financial-services repository, get her there. First she discounts free cash flow (FCF) and terminal value at the weighted average cost of capital (WACC):

```
PV = Σ [FCFt / (1 + WACC)^t] + [Terminal Value / (1 + WACC)^n]
```

Then she bridges from enterprise value to equity value:

```
Enterprise Value = PV of Projected FCF + PV of Terminal Value
Less: Net Debt (Total Debt - Cash)
Plus: Non-operating Assets
Less: Minority Interest
Less: Preferred Stock
= Equity Value

Price Per Share = Equity Value / Diluted Shares Outstanding
```

The share count in the final division is the diluted one.